**Q: Sketching a reporting bot: it pulls numbers from one MCP server and gets a rendered chart from a second. Two calls and some glue code?**

One request can attach both. Connecting to multiple Model Context Protocol (MCP) servers in a single request is a key feature of the MCP connector, which is in beta in the Claude Messages API. List both servers in `mcp_servers`, each with a unique `name`, and add one `mcp_toolset` entry to `tools` for each name. The chart is covered too, because the connector can get images from MCP tools, with charts and screenshots as typical cases. Both servers need to be publicly exposed through HTTP at `https://` URLs.